A meal-planning app runs on Amazon Bedrock, and its developer finds that simple ingredient swaps come back slower and wordier than they need to be. She has been appending "keep it brief" to every prompt.

The effort parameter is the direct control: it sets how many tokens Claude spends on a response, and lower levels give up some capability for faster, cheaper output. In the Messages API she sets it in the request body:

```json
{"output_config": {"effort": "low"}}
```

Her model has to be on the Amazon Bedrock list for the Messages API. That list holds Claude Fable 5.1, Claude Mythos 5.1, Claude Fable 5, Claude Mythos 5, Claude Opus 5.5, Claude Opus 5, Claude Opus 4.8, Claude Opus 4.7, Claude Sonnet 5.5, Claude Sonnet 5 and Claude Haiku 5.5. If she omits the value, the model's default level applies.